**The signature on the assertion verifies. How do I confirm it was meant for my server and this client?**

Three checks cover that in Enterprise Managed Auth for Claude connectors (Team and Enterprise plans), where Claude posts an identity assertion, a signed JWT, to your token endpoint.

For the audience, `aud` must be your authorization server's `issuer` exactly as you publish it. It may arrive as a string or as an array with one element, such as `["https://auth.example.com"]`. For the client, the `client_id` claim inside the assertion must equal the `client_id` sent with this token request. For the subject, a `sub` claim has to be present. Reject a failure of any of the three with `invalid_grant`.